**GitHub skill loading in Claude Managed Agents**

GitHub skill loading, released for Claude Managed Agents on August 7, 2026, gave a session the skills stored in a repository that it mounts. The session looks in one directory at the repository's root:

```
.claude/skills
```

Skills there are discovered automatically at session start, and the agent can use them for that session.